**Q: We're kicking off our first agent project at a big company. I figured we'd build the thing first and leave access requests and the security review until it works. Reasonable?**

Anthropic's forward deployed engineering (FDE) team advises against that order. In a Notes from the Field article by Abby Sticha, dated December 7, 2026, the team says that in its experience most of the schedule risk in an agent build sits in the readiness checklist: systems and environments, process knowledge, data access, people, and security and compliance. It suggests starting access requests, environment provisioning, and security and architecture reviews on day one. The reason is that these items often depend on other teams and can take longer than building the agent itself.